**Q: I'm moving our Claude Code GitHub Action to our cloud provider. I assume I generate an access key for a cloud user and paste it into the repository secrets?**

No access key is involved. When Claude Code GitHub Actions runs through Amazon Bedrock, Google Cloud's Agent Platform, or Microsoft Foundry, the workflow authenticates with an OpenID Connect (OIDC) token that GitHub issues to it. You configure your cloud to trust that token, and each workflow run then receives short-lived cloud credentials. No long-lived cloud credential is stored in the repository. The cloud secrets you do add are identifiers, such as an IAM role's ARN on AWS or a client ID on Azure. The workflow also needs the `id-token: write` permission, which GitHub requires before it issues the OIDC token.